**Seeing minor findings in a Claude Code review**

Minor findings no longer appear by default in some Claude Code reviews, which now look for missed bugs. The change applies on Opus 5.5 and Fable below max effort, in both terminal and cloud use. Adding the flag `--include-nits` or `--include-pre-existing` makes the hidden findings visible. This is how the `/code-review` command works from Claude Code 2.1.348.